A wedding photographer who tracks her bookings on a task board installs Anthropic's small-business plugin in Cowork. Her board tool now shows up twice, once working and once unauthorized, and she suspects she broke something.

Nothing is broken. As `shared/connector-neutrality.md` explains, the plugin's manifest (`.mcp.json`) declares every connector in the router map so that Cowork's plugin page can list them. Cowork registers each declared server under the plugin's name, such as `small-business:trello` or `small-business:hubspot`, and does not always merge it with the same product on the owner's account. An owner with Trello attached can therefore see both `Trello` (authorized) and `small-business:trello` (unauthorized): "Same product, same server, two entries."

The plugin cannot make Cowork show one entry, because that is a platform behaviour. Until it changes, the file says the plugin behaves correctly with one entry, two, or two where one is unauthorized.